Halfway through planning a meal-kit subscription assistant, a product engineer hears that agent memory "isn't available if you buy Claude through AWS." She starts sketching her own database for customers' disliked ingredients.

The rumour is too broad. On Claude Platform on AWS, the Anthropic-operated route to Claude with AWS IAM access control and billing, Managed Agents sessions in cloud environments attach memory stores as usual. The limit covers only sessions on self-hosted environments, which cannot attach a memory store. That refusal comes early: the request is rejected at session create, before the session does any work.

Her decision therefore depends on the environment type. If the assistant's sessions use a cloud environment, she can attach a memory store and drop the home-made database. If they must use a self-hosted environment, memory stores are unavailable to those sessions.